# Architecture Discussion: Does a Model Router Need to Know About Prefix Checks?

Two engineers are reviewing a router that sends Claude API traffic to Claude Opus 5 or Claude Opus 5.6 and lets users branch a conversation.

**Priya:** Which of our routes run the prefix check, the test that fails when `system`, `tools`, or an earlier message changed after a thinking block was produced?

**Tomas:** The Opus 5.6 route does. The check belongs to models with preserved thinking: Claude Opus 5.6 and 5.5, Claude Sonnet 5.6 and 5.5, Claude Haiku 5.5, Claude Fable 5.2 and 5.1, and Claude Mythos 5.2 and 5.1. They run it on the Claude API and on some cloud platforms.

**Priya:** Suppose a conversation holds thinking from Opus 5 and we send it to Opus 5.6.

**Tomas:** Two conditions have to hold for a block to be checked: a model on that list produced it, and the request goes to a model on that list. On the Claude API, Opus 5 doesn't run the check, and the check doesn't cover Opus 5's blocks.

**Priya:** Branching worries me. A branch gets a new conversation ID in our database, and a teammate may be the one continuing it.

**Tomas:** The check sees none of that. It examines content only, with no regard to sessions, IDs, or users, so a fork carrying the same content passes.

**Priya:** Branching from turn 3 of ten sends something very different from the last request.

**Tomas:** The last request plays no part. Each block is measured against what its `signature` recorded when Claude produced it. As long as we copy turns 1 to 3, `system`, and `tools` exactly, the branch is valid.